**Which specs describe the bytes on the wire for the Access Transparency log's checkpoints and tiles?**

Two C2SP specifications cover the tiles, entry bundles, and checkpoints of the transparency log (beta): C2SP tlog-tiles (https://c2sp.org/tlog-tiles) and C2SP signed note (https://c2sp.org/signed-note). The tlog-tiles specification is an open one that serves a log as signed checkpoints, which are short statements committing to every entry so far, plus static, cacheable tiles of hashes and entries.

A tlog-tiles client that supports ECDSA note keys can compute inclusion and consistency proofs from the hash tiles. A generic client needs a thin wrapper that sends the `x-api-key` and `anthropic-version` headers and, for a parent-organization key, the `organization_id` parameter. Endpoints and response shapes can change during the beta.